**What does the Sequential Thinking MCP server do? The name tells me nothing.**

Sequential Thinking supports dynamic and reflective problem-solving through thought sequences. It is one of the seven current official reference servers for the Model Context Protocol (MCP), which are the examples that demonstrate core MCP features and SDK usage.

Most of the other reference servers are described by what they give access to: Fetch handles web content, Filesystem handles file operations, and Git handles repositories. Sequential Thinking is described by a way of working instead, since its subject is problem-solving itself. To see how it is built, open the `src/sequentialthinking` folder in the `modelcontextprotocol/servers` repository on GitHub.